On a shared Linux research server, a graduate student uses a wildcard to block reads of certain files under a data tree. One directory in the tree cannot be listed from his account, and a subfolder beneath it that he explicitly allowed is missing inside the sandbox.

Anthropic Sandbox Runtime (srt) expands `denyRead` globs by listing directories. A directory that the expansion cannot list is denied as a whole, and nothing is bound back beneath the mount that hides it, `allowRead` and `allowWrite` paths included. The reason is that whatever the pattern matches under those paths cannot be found. The same happens to an entry that may be a directory: one the file system lists without a type and that cannot be looked at either.

A `denyRead` entry that cannot be inspected (say its parent is readable but not searchable), or that leads to `/`, hides the nearest directory above it instead.